An unverified number named as unverified is useful, and one dressed as computed is worse than none. That reasoning guides Claude for Manufacturing skills in sessions where no code can be run. They label the figures block, their table of reported numbers, and each important figure with the words "counted by reading, not computed — verify before relying on it," so that a manual tally never passes as a computation. Anthropic's plugin states this in `computed-figures.md`, which likens it to another plugin rule, `absent-is-not-zero.md`, turned from the data onto the method.